**Q: How were the themes pulled out of all those interviews in Anthropic's report on how people check Claude's work? By hand or by a model?**

A large language model (LLM) did the thematic coding, which is the step of sorting interview content into themes. In the September 2026 Anthropic Education Report "How people check Claude's work", the LLM coded the full corpus of interviews with Claude Academy participants against the research questions. For every theme, the exact list of transcripts behind it was retained so that the coding could be audited. The survey module was handled differently: it was parsed deterministically, meaning by rules. The report listed LLM-assisted coding among its limitations, and a human evaluator also reviewed at least 10% of every theme.